**What good project instructions contain in Claude**

Project instructions, the directions Claude follows in every chat of a project, typically cover four things:

- **Context about the work:** "This project is for creating marketing content for our B2B software product."
- **Process:** "First consider a blog structure that will entice this audience, then write the draft."
- **Tone and style:** "Use a professional but conversational tone. Avoid jargon when possible."
- **Specific requirements:** "Always include a call-to-action at the end of marketing copy."

They can also specify the expertise level and the response style Claude should use.